Diego inherited a Claude Managed Agents environment that already exists, and he wants Terraform to manage it without creating a second one. The `anthropic_beta_environment` resource in the Anthropic Terraform provider, a public beta, supports import. The `terraform import` command takes the resource address and the environment's ID:

```shell
terraform import anthropic_beta_environment.example_beta_environment '<environment_id>'
```

In this command `example_beta_environment` is only the example resource name, so Diego uses the name from his own resource block. He replaces `<environment_id>` with the identifier of the existing environment, which looks like 'env_...'. His resource block needs `name`, the only required argument of `anthropic_beta_environment`.